A database connection or loaded configuration that should live for a Python MCP server's whole lifetime can be set up in one async context manager. Code before the `yield` does the setup, the yielded dict makes the items available to all tools, and code after the `yield` runs as cleanup on shutdown. Passing that function to the FastMCP constructor registers it. Anthropic's mcp-builder skill calls this lifespan management in its Python guide and names the example function `app_lifespan`.

```python
@asynccontextmanager  # from contextlib
async def app_lifespan():
    db = await connect_to_database()
    config = load_configuration()

    yield {"db": db, "config": config}

    await db.close()

mcp = FastMCP("example_mcp", lifespan=app_lifespan)
```